Half of a podcast editing app's integration code does nothing but reshape objects. The app starts a Model Context Protocol (MCP) server as a local process, talks to it over stdio, and then rewrites each tool definition, prompt and resource by hand into the structures that the Claude API expects.

The Anthropic SDK already ships that translation layer as its client-side MCP helpers. These are functions that take MCP types and turn them into Claude API types, meant for applications that run their own MCP client connection, such as ones using local stdio servers, MCP prompts or MCP resources. The app keeps using the MCP SDK for its language (the TypeScript MCP SDK, for instance) next to the Anthropic SDK, and the helpers replace the hand-written mapping. In TypeScript they are `mcpTools`, `mcpMessages`, `mcpResourceToContent` and `mcpResourceToFile`.